Thirty days of Claude Pro at no charge were offered to users who supplied a valid payment method, in a promotion that expired April 1 and ended 30 days after redemption. Automatic renewal followed the free period, billed at the Claude Pro price current at that time plus applicable taxes, and it continued until cancellation. A subscriber could cancel at any time from account settings. The Consumer Terms of Service governed the offer, which appeared on Anthropic's page for the webinar "Best Practices: Claude for Excel and Claude for PowerPoint."